Creating, commenting, looking up, and deleting are among the actions named in the tools that Claude can use on the Padlet visual board platform. Deletion appears in `delete_comment`, `delete_automations`, and `delete_custom_fields`. Creation appears in `create_padlet`, `create_posts`, `create_post_connection`, and `create_padlet_arcade_activity`. Two further tools are `get_current_user_info` and `add_comment_to_post`. All nine are tools of the Padlet connector in the Claude marketplace.